Users of a Claude-powered spreadsheet-formula helper keep posting screenshots of bad answers in a team chat channel. The developer fixes each one by tweaking the prompt and then forgets about it. Now he needs test cases to check a bigger rewrite, and he has no conversation logs to draw on.

That channel is a source of inputs for an eval, a set of examples that the app is run against and graded on. In the `/claude-api build-eval` workflow, bug reports, support tickets and "this went wrong" examples rank second, right after production transcripts or logs. They are often the most valuable inputs, because each is a case someone complained about.

The practical step is to find the channel or tracker where such reports collect. Here the developer goes through the chat history and turns each reported request into an eval input.